The Message Batches API, Claude's service for processing Messages requests asynchronously at a 50 percent cost reduction, works together with prompt caching. Caching can lower both the cost and the processing time of batch requests, and its pricing discount can stack on top of the batch discount. One caveat applies: batch requests run asynchronously and concurrently, so a cache hit is never promised for a given request. Hits come on a best-effort basis.